**Restoring prompt-free tools or keeping hooks under a managed Claude Code policy**

An author whose personal or project skill lost its `allowed-tools` grant because it declares hooks has two options. Dropping the `hooks` entry from the frontmatter brings the pre-approval back, and no working behavior is lost, because the organization's setting already prevents those hooks from running. Retaining the hooks means relocating the skill to a plugin installed from a marketplace. This choice arises in Claude Code when the organization's managed `strictPluginOnlyCustomization` setting lists `hooks`.